A manager asks what the "Contract review" project cost last month and has no interest in any other claude.ai project. There's no need to pull every row of the Claude Enterprise report and discard the rest. The Usage and Cost Analytics API can return only the rows for that project, or only those for a single cost code, across a range of at most 31 days. What does this is a project or project tag filter, added to the beta report request by project and project tag.